**Worked example: fixed token overhead of a bash agent on different Claude models**

A team runs an agent on the Claude API with the bash tool and wants to know how many input tokens each request carries before any of its own content. Two amounts add up. One is the tool use system prompt, which the API inserts whenever a tool is present. The other is the bash tool definition: 325 input tokens on Claude 4.7 and later models and Claude Mythos Preview, and 244 on Claude 4.6 and earlier models.

With `tool_choice` set to `auto`:

- Claude Opus 4.5, Claude Sonnet 4.5 or Claude Haiku 4.5: 496 + 244 = 740 tokens.
- Claude Opus 4.6 or Claude Sonnet 4.6: 497 + 244 = 741 tokens.
- Claude Opus 4.7: 675 + 325 = 1,000 tokens.
- Claude Opus 4.8: 290 + 325 = 615 tokens.
- Claude Sonnet 5: 354 + 325 = 679 tokens.
- Claude Opus 5 or Claude Haiku 5.5: 286 + 325 = 611 tokens.

Setting `tool_choice` to `any` or `tool` swaps in a larger system prompt. It becomes 588 tokens on the three 4.5 models, 589 on the two 4.6 models, 804 on Claude Opus 4.7, 410 on Claude Opus 4.8, 474 on Claude Sonnet 5, and 406 on Claude Opus 5 and Claude Haiku 5.5. The gap is smallest on Claude Opus 4.1, Claude Opus 4 and Claude Sonnet 4, at 313 versus 315 tokens. Those three models, and Claude Sonnet 4.5, are retired except on certain cloud platforms.

These totals are a floor. Command outputs (stdout and stderr), error messages and large file contents consume additional tokens as the agent works.